`TranscriptsRemovalListsVersions` and `TranscriptsRemovalDeletesVersions` are the statements behind transcript removal in a customer-held Amazon S3 bucket for Enterprise Frontier Safeguards (EFS) on Claude Platform. The first grants `s3:ListBucketVersions` on prefix `transcripts/*`, and the second grants `s3:DeleteObjectVersion` on objects there. Both apply only to sessions whose source identity, the label naming the session's job, is `anthropic-efs-transcripts-removal`. A Deny in the role's trust policy blocks `sts:AssumeRole` with that label for every principal but `arn:aws:iam::804820989669:role/anthropic-storage-broker-transcripts`.